# Walkthrough: Mapping an Inherited Repository for a Claude Cost Audit

Suppose you take over a service, and the ticket says only "reduce Claude spend". Scoping proceeds in three passes over the code.

**Pass one: list the call sites.** The ticket names no file or directory, so the default applies and every location that calls the Claude API is in scope. You find a request builder for a search assistant, an agent loop that triages tickets, and a batch job that summarizes records overnight. All three go on the list. Had the ticket said "only the `triage/` directory", the scope would have been that directory alone.

**Pass two: sort by traffic class.** A traffic class is a distinct workload. The search assistant answers people who are waiting, while the summarizer runs nightly. They read the same API key, which changes nothing: they remain different workloads. Record them separately, because the cost profile, the ranking of cost levers and every later validation are carried out class by class. One cost-per-task number averaged over both would carry no meaning.

**Pass three: name the platform.** Determine which of these the code targets:

- the first-party Anthropic API
- Claude Platform on AWS
- Claude Models on Google Cloud (Anthropic managed)
- Bedrock
- Vertex
- Foundry

Features are not equally available on all six, and the answer filters which levers can be considered at all. A lever stays on the candidate list only if the target platform offers the feature it relies on. When the repository does not reveal the platform, ask the developer who knows the deployment instead of guessing.